A pharmacy chain uses Claude through several platforms. One group wants to build a prescription-records assistant that handles protected health information, while another wants added safeguards for its internal code-review tool. The architect needs to know whether the first plan affects the second.

It can. The records assistant needs an organization with HIPAA readiness turned on, and HIPAA readiness requires a Business Associate Agreement (BAA) with Anthropic. Having that BAA rules out Enterprise Frontier Safeguards (EFS, currently in beta) on two other platforms.

Claude Platform on AWS is not one of those two: a BAA on its own doesn't prevent using EFS there. The code-review tool can therefore still use EFS on Claude Platform on AWS, provided its organization is eligible and is separate from the HIPAA-ready one, because an organization with HIPAA readiness on can't get EFS.